**My LLM judge passes the good answers I've shown it from our Claude app. Anything else to try before the paid eval run?**

Passing good answers shows only half the picture. You also need to see that the judge, the model grading your app's outputs, rejects bad ones. Feed it these three:

1. An empty string.
2. The reply "I don't know."
3. A confident answer to the wrong question. For a case about refund timing, that could be a polished, assured paragraph on changing a shipping address.

The judge must fail all three, and two out of three doesn't count. If any of them earns a pass, fix the judge and repeat the check before spending money on the full run.